**Q: I sent one prompt through the Claude Agent SDK and the cost came back higher than I expected. I assumed one prompt meant one agent, plus maybe one helper. What happened?**

A single prompt isn't limited to one helper. In the Claude Agent SDK, Claude chooses for itself when to spawn subagents (separate agent instances for subtasks) and how many to start. A subagent can also spawn its own subagents, so one prompt can branch into a tree of agents.

Every subagent in that tree makes its own API requests, and those requests count toward the query's `total_cost_usd`. To bound the growth, cap nesting depth, concurrency, and spend. Those limits are dependable from TypeScript SDK v0.3.219 and Python SDK v0.2.127 onward; on earlier releases some are missing or default differently.